**Our Claude Code plugin loads perfectly on my Windows PC, but my teammate on a Mac gets "path escapes plugin directory" for a file that is definitely inside the plugin. What gives?**

Check the path for Windows-style separators. On macOS and Linux, Claude Code turns down any plugin component path with a backslash in it, wherever the backslash appears and even if the path never leaves the plugin. Windows accepts such a path, which explains why only your teammate sees the error. The message states the reason:

```text
commands path escapes plugin directory: ./commands\deploy.md — its path contains a backslash, which is not resolved reliably on this platform
```

Rewrite the path the plugin declares using forward slashes, so `./commands\deploy.md` becomes `./commands/deploy.md`.